A ski-resort concierge bot written in Java has a test utility that takes an optional address override and hands the `Optional<String>` straight to the request builder. Another helper passes `null` when no override exists, then null-checks the address afterward. Neither approach works after the SDK upgrade.

The `HttpRequest` builder in the Claude API Java SDK release for API version `2026-10-21` has dropped the `baseUrl(Optional<String>)` overload, and `baseUrl(String)` no longer accepts `null`. Resolve the optional to a concrete string first:

```java
Optional<String> override = Optional.empty();

HttpRequest request = HttpRequest.builder()
    .method(HttpMethod.GET)
    .baseUrl(override.orElse("https://api.anthropic.com"))
    .build();

String url = request.baseUrl();
```

Skipping the call isn't an option either, since `build()` throws an `IllegalStateException` without a base URL. On the reading side, the getter `baseUrl()` still returns a plain `String`, and it is now never `null`. The null check written for v2 can be deleted.